**From a test-runner request to its reported outcome (Claude Managed Agents, Ruby)**

Say the agent in a beta Managed Agents session calls a custom tool of yours that runs a test suite. The request arrives as an `agent.custom_tool_use` event, and its `evaluated_permission` comes first. On `deny`, skip the tool and send no answer. On `ask`, confirm the call before executing it. Once the tests have run, report the outcome as text, quoting the request event's `id`, in an event of type `user.custom_tool_result`.

```ruby
# event is the agent.custom_tool_use event
client.beta.sessions.events.send_(
  session.id,
  events: [{type: "user.custom_tool_result",
            custom_tool_use_id: event.id,
            content: [{type: "text", text: "All 42 tests passed."}]}]
)
```